**Two rules for a skipped progress update**

A skipped progress update, in an async tool loop on the Claude Messages API, is new output from a still-running tool call that the loop decides not to send this time. Two things follow from the skip. The loop keeps the update's output, and it sends no request. In the sample Python loop, once it's extended for progress updates, the function that skips is `add_results`.